**Running checks in Claude Code without being asked**

A review ahead of each commit, security checks that nobody has to request, and CI-like quality gates on a developer's local setup all call for work that starts from an event rather than a prompt. Claude Code lets users define a shell command, an HTTP endpoint, or an LLM prompt that fires at a given point in its lifecycle and can launch subagent tasks with no manual step. Anthropic's subagents guide recommends this feature, hooks, for those three needs.